Estimating the cost of a Claude API workload can take more than the base input and output prices. For Claude Sonnet 5.5 those base prices are $2 and $10 per million tokens, but a job that uses the Batch API or prompt caching also depends on the batch discount and on the model's own caching rates. All of these appear in the complete price list on the Claude Platform Pricing page: https://platform.claude.com/docs/en/about-claude/pricing.